A design consultancy's brand-guidelines plugin has dozens of old builds, and a developer wants to prune the oldest while keeping the current one. A second plugin, made for a finished client project, should go entirely.

The Claude Enterprise Plugins API handles only the second wish, because a single version cannot be deleted. `DELETE /v1/organizations/plugins/{plugin_id}` removes a plugin permanently, with all of its versions and their files, just as an administrator's delete in claude.ai does. There is no undo, so the brand-guidelines plugin should stay untouched. For the finished project, use an Enterprise Admin API key with the `write:plugins` scope and the Python SDK:

```python
import anthropic

client = anthropic.Anthropic()

deleted_plugin = client.organization.plugins.delete("plugin_01Hq3vX8kZcN2mB7pR4tY9wL")

print(f"plugin_id: {deleted_plugin.plugin_id}")
```

The response has `type: "plugin_deleted"` plus `plugin_id` and `id`. A plugin in a Git-synchronized marketplace returns `400` instead.